**Q: One field in my attach call got refused, and the workspace ended up with nothing attached. Is that all-or-nothing?**

Using the Claude Admin API with Enterprise Frontier Safeguards (beta), I sent one attach request naming our own bucket in both `safeguards_storage` and `transcripts_storage`. It came back 400 over the transcripts part, and the safeguards part didn't stick either.

**A:** For that request, yes. A failed check on `transcripts_storage` changes nothing, so the `safeguards_storage` value sent with it isn't attached. You can get part of the way by resending the identical request with `transcripts_storage` removed. If Anthropic accepts that version, the workspace has `safeguards_storage` attached and nothing for transcripts. Acceptance isn't guaranteed: the shorter request can itself be refused with `transcripts_storage_required`.